**Q: I'd like my app to use the anthropic gem straight from the GitHub repository instead of a published release. What are my options?**

The Anthropic SDK for Ruby can be used that way in two forms, both set up in your application's `Gemfile`. One is to install via git by pointing the gem entry at the repository URL:

```ruby
gem "anthropic", git: "https://github.com/anthropics/anthropic-sdk-ruby"
```

The alternative is to clone the repository yourself with `git clone` and reference that local copy by its path:

```bash
$ git clone -- 'https://github.com/anthropics/anthropic-sdk-ruby' '<path-to-repo>'
```

```ruby
gem "anthropic", path: "<path-to-repo>"
```

In the second form, `<path-to-repo>` stands for the directory you cloned into.